The HIPAA configuration is a Claude Enterprise organization setting that brings Claude Code (local mode) and Cowork (local mode) under Anthropic's Business Associate Agreement (BAA), and applying it is separate from enabling HIPAA for the organization. If an organization has enabled HIPAA but not applied the configuration, members can still use Claude Code and Cowork wherever an Owner has them turned on. In that state, Cowork is not covered, and Claude Code in the terminal and Code tab is covered only with zero data retention (ZDR) for Claude Code, which is for qualified accounts only.